**Q: Where do things like "how long can this label be" and "what shows while data is loading" go in a handoff?**

Anthropic's `design-handoff` skill, found in the design plugin of the anthropics/knowledge-work-plugins repository, files both under content specifications. That area of a developer handoff has five items: character limits, truncation behavior, empty states, loading states and error states. Your label question falls under character limits, and truncation behavior covers how text gets cut off when it runs too long. What appears while data is arriving is the loading state. The empty state describes what to show when there is no data, and the error state describes how a failure appears.